One session at an auction house for used machinery stays alive through a week of follow-up questions about lot descriptions. On Friday the developer wants the plan behind Monday's bulk job and considers redoing the job if the agent can't produce it.

In Claude Managed Agents (beta), that plan is a dynamic workflow, and the agent can print it only from its own context. The event to look for is `agent.thread_context_compacted` on the primary thread, the agent's own thread in the session. After context compaction there, the agent may no longer have the workflow.

Redoing the job recovers nothing, since every new run has a new workflow, and Monday's would remain unknown. If the workflow is gone, the developer works from what Monday's run left: the phases in `workflow_run.created`, each thread's `agent.thread_message_received` first input, and the `system` of agents that the workflow defined.